`--case <glob>` and `--tag <tag>` are the two filters of `claude plugin eval`, the Claude Code command (v2.1.269 or later) for testing plugins. `--case` matches a glob pattern against case names. `--tag` accepts a list and keeps any case that carries at least one of the given tags.

```bash
claude plugin eval . --case "changelog-*"
```

Because `--tag` takes a list, the target (`.` here) has to be written before it.